**Caching API reports for multiple accounts. Which API Connections skill?**

Use `api-cache-and-freshness`, one of the skills in the API Connections - Automations.app plugin on the Claude marketplace. According to the listing, it designs scoped API report caching, fresh retrieval, stale-result labeling and invalidation. Stale-result labeling means marking results that are out of date, and invalidation means ceasing to treat a cached entry as valid. The listing says the skill designs all of this without cross-account leaks, which is the case where one account's data reaches another account.